In a cloud session or the desktop app, Claude Code can look through claude.ai plugins and skills and present cards of items to add. Searching your plugin catalog is the work of `SearchPlugins`, and a card of suggested plugins comes from `SuggestPluginInstall`. For skills, the search runs through `SearchSkills` and the card through `SuggestSkills`. These four tools appear in the same sessions as `ListPlugins`, which lists your enabled plugins, so none is available on third-party providers.